**Briefing: the Anthropic Terraform provider enters beta**

**What was announced.** On Dec 3, 2026, Anthropic published an entry in the Claude changelog titled "Manage the Claude Platform with Terraform." The entry said that the Anthropic Terraform provider was available in beta and that users could now manage Claude Platform resources as code.

**What "as code" means here.** Terraform is a tool for managing infrastructure as code, and a provider is the component that lets it work with a particular platform. Anthropic's provider does this for the Claude Platform, so the platform's resources can be described in code and changed through that code.

**How changes are made.** According to Anthropic, "Changes follow the same review, plan, and apply steps as the rest of your infrastructure." A team that already reviews, plans and applies its other infrastructure changes puts a Claude Platform change through those three steps as well.

**How the entry is classified.** The changelog entry carries three labels besides its Beta status:

- The surface is CLI.
- The department is Engineering.
- The account type is API.

**Release stage.** The Dec 3, 2026 announcement described a beta release, and the changelog marked the entry as Beta next to its date.